**Q: Once `/customer-research` finds an answer to a customer's pricing question, I assume it treats that as ready to send without comment?**

No. When research is meant to answer a customer question, the customer-research skill in Anthropic's customer-support plugin tells Claude to flag answers involving product roadmap, pricing, legal or security topics, since these may need review. Three further instructions apply to customer-facing research. Claude notes if the answer differs from what may have been communicated previously. It suggests appropriate caveats for the customer-facing response. It also offers to write the reply, using wording such as: "Want me to draft a response to the customer based on these findings?"